Arjun has bundled his library's book-search widget into one HTML string and needs his TypeScript server to hand it to Claude, without a surrounding card and with the host's typeface available.

An MCP App's UI resource is registered with `registerAppResource` and `RESOURCE_MIME_TYPE` from `@modelcontextprotocol/ext-apps/server`:

```ts
import {
  registerAppResource,
  RESOURCE_MIME_TYPE,
} from "@modelcontextprotocol/ext-apps/server";

registerAppResource(server, "My Widget", "ui://my-app/widget.html", {}, async () => ({
  contents: [
    {
      uri: "ui://my-app/widget.html",
      mimeType: RESOURCE_MIME_TYPE,
      text: widgetHtml,
      _meta: {
        ui: {
          prefersBorder: false,
          csp: { resourceDomains: ["https://assets.claude.ai"] },
        },
      },
    },
  ],
}));
```

Here `widgetHtml` is the widget's bundled HTML string. `prefersBorder: false` requests a borderless frame, and the `resourceDomains` entry lets the `applyHostFonts` helper load Anthropic Sans. Because `resourceDomains` also adds its origins to `script-src` and `style-src`, Arjun lists only origins that he trusts to serve executable code.